An average quoted alone can mislead when a business metric is skewed, and one way to expose the problem is to place the median next to it. If the mean and the median sit significantly apart, the data is skewed. For that reason Claude is instructed always to give both figures together whenever it reports business metrics, an instruction found in the statistical-analysis skill of the Data Analyst plugin in Anthropic's knowledge-work-plugins GitHub repository.